**Q: How do I make Claude Tag mention-only in a Slack channel, and will that affect just me?**

Set the channel's **How Claude participates** setting, which controls when Claude replies to the channel's messages, to **Only when @-mentioned**. You can ask Claude directly in the channel:

```text
@Claude only respond in this channel when someone @-mentions you directly.
```

Claude confirms the change, and it applies to everyone in the channel, not only to you. Threads that Claude already joined are the exception, because they keep forwarding replies to it. Quiet each of those from inside the thread with `@Claude only respond when I @-mention you`.